Reading and analyzing transcripts is time-consuming and tedious: that was the complaint attorneys frequently raised when Steno asked them what other technology would give them a better litigation experience, according to Steno Co-Founder Greg Hong. The feedback led to a transcript analysis platform driven by Claude 3 Opus. In Hong's words, "When we saw what Claude could do, building Transcript Genius was a no-brainer."